Last month Jonah built a Python tool server by annotating function arguments and letting the library work out the rest. Now he is adding a custom weather lookup to an agent project built on a different Anthropic library, and he is about to paste in the same annotated signatures.

That habit comes from the MCP Python SDK, whose `@mcp.tool` decorator generates a tool's JSON schema from type hints and pydantic `Field` annotations. His new project uses the Claude Agent SDK, which has a separate decorator, `@tool`, for defining custom tools. It expects an explicit `input_schema` argument describing the tool's inputs, rather than `Field` annotations on the function signature. In Python, Jonah can supply a dict that maps parameter names to types, such as `{"latitude": float}`, or a full JSON Schema dict when the inputs are more complex.